A session budget and `max_tokens` are separate controls on the Claude Platform, each with its own job. The session budget limits how much a single Claude Managed Agents session can spend. The `max_tokens` parameter limits how long a single response can be. Developers should set each control where it applies and keep a workspace spend limit behind both of them as the final backstop.